**Q: Why is there sometimes a short pause before my first subagent starts? It seems longer in my `claude -p` scripts.**

Claude Code 2.1.327 introduced a wait. The first subagent on a given model now waits for that model's settings from Anthropic instead of starting without them. The limit is up to 1.5 seconds normally and up to 10 seconds in `claude -p`, the non-interactive mode, which fits the longer pause in your scripts.

Two other cases gained a wait in the same release, this time for plugins. Restarted background subagents now wait for plugins to load, and so do turns that start by themselves.